A developer building a recipe-planning app in PHP sets up a fresh Claude assistant, with the same name and instructions, every time a user opens a chat. The definitions pile up, and none differs from the others.

Claude Managed Agents, a beta feature in the Anthropic PHP SDK, removes the need for this because agents are persistent. An agent is the stored object that holds the model, system prompt and tools, and a session is one run of it. The developer calls `$client->beta->agents->create` once, saves the returned `$agent->id`, and passes that ID to every later `$client->beta->sessions->create` call:

```php
// $storedAgentId and $storedEnvironmentId were saved during setup
$session = $client->beta->sessions->create(
    agent: $storedAgentId,
    environmentID: $storedEnvironmentId,
    title: 'Meal plan chat',
);
```

Each new chat becomes a new session, while the single agent stays in place.